**`anthropic-efs-review-<bucket_name>` and other policy names**

`anthropic-efs-review-<bucket_name>` is the name of the review role's inline IAM policy in the Amazon S3 Terraform setup file for Enterprise Frontier Safeguards (EFS). The transcripts role's policy follows the same form, `anthropic-efs-transcripts-<bucket_name>`. Both take the suffix from `var.bucket_name`:

```hcl
resource "aws_iam_role_policy" "review" {
  name = "anthropic-efs-review-${var.bucket_name}"
  role = aws_iam_role.transcripts_and_review["review"].id
  # ...
}
```

The policies for erasing media and for verification have no suffix and are always called `anthropic-media-erasure` and `anthropic-verify`.